Moving past the first page of Glean search results requires copying one value from the response into the next request, unchanged, since the token is opaque. The first request leaves that value out. A client can tell that it has reached the end in two ways: `hasMoreResults`, a boolean, reports whether a further page exists, and the token itself is missing from the final page. According to the enterprise-search skill's API reference, this token is the `cursor` field of `POST /rest/api/v1/search`.

```json
{"query": "vacation policy", "cursor": "...", "requestOptions": {"facetBucketSize": 10}}
```